**How to ask the Human Resources plugin for an onboarding plan or a policy summary**

The Human Resources plugin, listed in the Claude marketplace on claude.com, is meant to streamline people operations. The work its listing covers is policy guidance, onboarding, recruiting, compensation analysis and performance reviews, and the listing presents it as helping to maintain compliance and keep a team running smoothly. The steps below follow two of its published examples.

1. **Add the plugin.** The marketplace listing for Human Resources has an "Add to Claude" button, which opens in a new tab.

2. **For a new hire, request an onboarding plan.** The listing's example for onboarding is:

   "Create a 30-60-90 day onboarding plan for a new product manager"

   This wording states the format of the plan, which is 30-60-90 day, and the role that the plan is for, a new product manager.

3. **For a question about company rules, request policy guidance.** The listing's example here is:

   "Summarize our PTO policy and how it applies to part-time employees"

   PTO stands for paid time off. The prompt has two parts: a summary of the organization's own policy, and an account of how that policy applies to one group of staff, the part-time employees.

Both examples are single sentences in ordinary language. Each opens with an action, "Create" or "Summarize," and each identifies the people concerned.